**Continue, pause or stop: a decision guide for Default Attack Surface Reduction**

Stage 1 of the attack-surface-analysis skill in Anthropic's Claude Security plugin for Claude Code finds candidates, meaning code reachable by default but unused by default functionality, and drafts gates that put them out of reach. The skill names the situations in which Claude should hand a decision to the user.

**A reachability trace cannot be finished.** Claude is told to follow every code path across the whole codebase, yet a claim stands only on a recorded trace from a named entry point. Without one, the candidate is unproven: it is left out of all counts and listed separately. If that candidate also ranks high on complexity times exposure, the instruction is to pause and ask the user.

**A gate cannot avoid changing behavior for some non-default configuration.** Claude pauses here as well and asks whether the user is aware of the tradeoff.

**A likely vulnerability appears mid-audit.** Three rules apply. Claude flags it immediately, treats the details as sensitive, and leaves all reporting to the user, coordinated disclosure included.

**The next action would be contacting upstream, filing a report or publishing anything externally.** The wording for this case is "STOP, the user does this."

Two items on the stage's completion checklist check these limits at the end:

- "No network access occurred."
- "Nothing was published, reported or sent to anyone on the user's behalf."